Someone who wants Claude to produce cited reviews of commercial real estate paperwork can find a connector for that work in the Claude marketplace on claude.com. The listing covers five kinds of documents in its tagline: rent rolls, T12s (T12 operating statements), OMs (offering memoranda), loans and leases. The connector is named CREparser Deal Review, and it can be added to Claude from that listing page.